**The kotlin-lsp skill**

`kotlin-lsp` is the one skill included in Kotlin LSP, a plugin in the Claude marketplace. The skill relies on kotlin-language-server to supply real-time Kotlin code intelligence. According to the marketplace listing, it gives Claude instant error detection, go-to-definition, find-references and type info for `.kt` and `.kts` files. Its description lists phrases that trigger it, and "kotlin lsp" is one of them.